Three identifiers reveal that a project meant for the Zoom Video SDK has taken another route. Asking for `meetingNumber` or using `join_url` places an implementation outside the Video SDK flow, and creating resources through `/v2/meetings` as part of joining puts it on the REST/Meeting path. The Video SDK 5-Minute Preflight Runbook names this check the wrong-path detector. The runbook is included in the partner-built Zoom plugin in Anthropic's `knowledge-work-plugins` repository.